# Troubleshooting: a diff panel shortcut does nothing in Claude Code

**Symptom.** You bound a key to a diff panel action in `~/.claude/keybindings.json`, ran `/diff` in fullscreen rendering, and the key has no effect on the panel.

**Check 1: which panel is open?** Claude Code has two panels that `/diff` can open in fullscreen rendering. The built-in `cc-plugin-diff` mod draws one, and it handles three actions:

| Action | Default | Effect |
| :- | :- | :- |
| `app:cycleDiffBase` | Ctrl+X B | Steps the comparison base from this session to uncommitted to branch |
| `app:diffFileListUp` | Ctrl+Up, Meta+Up | Scrolls an overflowing file list up |
| `app:diffFileListDown` | Ctrl+Down, Meta+Down | Scrolls an overflowing file list down |

Three more actions reach only the earlier panel: `app:toggleReplTab` opens or closes it, `app:toggleDiffNoiseFilter` shows or hides test and generated files, and `app:toggleDiffPreSession` expands or collapses the changes that predate this session. To get that panel from `/diff`, disable `cc-plugin-diff` in `/plugin`. All three ship without a key, so they also need a binding from you.

**Check 2: is the binding in the right context?** A context is the part of the interface where a block of bindings applies. Only `app:cycleDiffBase` lives in `DiffPanel`, the context that is active while the panel is open. The five remaining actions are `Global`, which applies everywhere in the app:

```json
{
  "bindings": [
    {
      "context": "DiffPanel",
      "bindings": { "ctrl+y": "app:cycleDiffBase" }
    },
    {
      "context": "Global",
      "bindings": { "ctrl+q": "app:toggleDiffNoiseFilter" }
    }
  ]
}
```

The keys here are examples. The second block matters only with the mod disabled.

**Check 3: does the list overflow?** The two file list actions scroll the list when it overflows, so test them against a change set with many files.